Lena's gateway accepted Claude's requests for weeks and then began failing every signature check. When she first set it up, she had pasted one public key into a configuration file to save a network call.

That shortcut breaks because the signing keys for Claude Tag identity tokens, used by Federated agent access, rotate. A verifier that an organization runs itself must not pin a single key. It should select the key by the token's `kid` header from the JSON Web Key Set (JWKS) at `https://identity.anthropic.com/agents/jwks.json`. On seeing a `kid` it doesn't know, it should refetch the JWKS before rejecting the token.

Most JWKS libraries do this by default, so Lena replaces the pasted key with such a library. Her team's AWS and Google Cloud connections need no such change, because those providers manage their own key caches.